# Code review: secret values for a self-hosted Agent Proxy on a VM

This change adds three credentials to Claude Code's self-hosted Agent Proxy. Each is saved on claude.ai as a secret reference, `secret:<id>`, which names an entry in the proxy's secrets file.

```ini
# systemd unit
Environment=WIKI_PASSWORD=svc-user:pa"ss\word
```

```text
example-api-token  ->  abc123
aws-cred           ->  <secret access key only>
```

**`Environment=` line.** Secret values must stay out of the unit's `Environment=` lines. A root-owned `EnvironmentFile=` with mode 600 is allowed, but systemd can change values containing quotes or backslashes there, and this password has both. Use `file:` material. The proxy rereads a `file:` value on every request, whereas an `env:` value is read at start and needs a restart to change.

**`WIKI_PASSWORD` contents.** A Basic credential stores only the password. `svc-user` goes in the claude.ai form as plain text; a username can't be empty or include a colon or control character. The proxy adds the colon itself and sends `Authorization: Basic`.

**`example-api-token`.** The proxy strips trailing newlines and otherwise uses a value exactly as stored, so nothing adds the prefix. A bearer value is the full header value: `Bearer abc123`.

**`aws-cred`.** An AWS SigV4 value is the entire credential, as JSON on a single line:

```json
{"access_key_id":"<id>","secret_access_key":"<secret>","session_token":"<token>"}
```

Include `session_token` only if the credential has one. It has to go here, because a SigV4 credential that contains a reference doesn't save a session token.